**I'm wiring up signature checks for Inference hooks. Can my code assume the `webhook-*` headers exist from day one, and what is `webhook-id`?**

Not from day one. Anthropic includes the `webhook-*` signature headers on Inference hooks requests once your Claude Enterprise organization has a signing secret, so requests sent before then arrive at your AI security server without them.

As for `webhook-id`, it carries the same value as `request_id` in the JSON body. A body with `"request_id": "req_abc123"` comes with `webhook-id: req_abc123`. The value is an opaque identifier for one frame (a single request body for a hook event), meant for correlation.